Claude Code is the full development environment for engineers who write, test or ship software. It provides direct codebase access, plan and code modes, visual diffs, git integration, and local or remote environments. Anthropic's deployment guide describes it as the place where an organization's developers already live and says that Claude Cowork, the surface for knowledge work, does not try to replace it.